Researching and booking a Barcelona trip that fits a user's schedule takes a plan to follow, context to read and actions to perform. With the Model Context Protocol (MCP), the actions are calls like `searchFlights`, `searchHotels`, `checkWeather`, `bookVacation`, `createCalendarEvent` and `sendEmail`, spread across different servers and known as tools. The context, such as calendar availability and travel history, comes from resources. The plan that guides the model to use both together is a prompt, in this case "Plan a vacation".